When Claude is connected to a team's legal matter data in HighQ, two limits apply to what it can do. First, the connection only reads data. Second, the permissions a user already has in HighQ always govern access, according to the listing on the Claude marketplace. Both conditions are stated for the HighQ plugin, whose tagline is "Securely search your HighQ matter data".